`onRawDataStatusChanged(RawDataStatus status)` is a callback of `IZoomVideoSDKRawDataPipeDelegate`, the Zoom Video SDK interface that receives raw data from a pipe. For a screen share, it reports `RawData_On` when the share raw data stream has started and `RawData_Off` when that stream has stopped. The Zoom plugin's Windows example separates the two values with a `switch`:

```cpp
void onRawDataStatusChanged(RawDataStatus status) override {
    switch (status) {
        case RawData_On:
            // Share raw data stream started
            break;
        case RawData_Off:
            // Share raw data stream stopped
            break;
    }
}
```